Noor is building a Claude Code plugin that bundles its own tool server. Her first launch had a typo in the start command, and now new sessions skip the server with `Skipping connection (recent failure cached; retries automatically in 15 min, or edit the plugin config to retry now)`. She has been setting a timer between tests.

The timer isn't needed. Claude Code skips a plugin's stdio MCP server for 15 minutes after a failed connection, but a developer can get an earlier attempt by editing the server's entry. Noor changes the server's `command`, `args`, or `env` in the plugin's `.mcp.json` or `plugin.json`. Claude Code then tries the connection in the next session or `claude -p` run that loads the changed entry, so correcting her typo in `command` is enough. If that attempt also fails, she sees its actual error.